# Local and remote session transcripts compared: what ends their availability

The Compliance API gives Claude Enterprise organizations two families of session endpoints. Local sessions run on users' machines, and remote sessions include those that run in the cloud, such as Cowork in the cloud. Neither family offers deletion, because the session endpoints are read-only. Transcripts disappear for other reasons, and those reasons differ by family.

## Local sessions follow a clock

| Organization setting | Local transcript retention |
| --- | --- |
| Default | 6 years |
| Finite custom conversation retention period | That period |
| HIPAA readiness enabled | 30 days |

Claude in Chrome, the browser extension with a side panel, adds two rules for its local sessions. They are not captured at all while HIPAA readiness is enabled for the organization or while zero data retention (ZDR) is in effect for them. A captured session also stays when the user deletes the conversation or the scheduled shortcut (a saved prompt that runs on a schedule) that started it.

## Remote sessions follow what they belong to

Remote transcripts have no default retention period. They can still be removed along with something else:

- **A chat.** Cloud sessions that Claude starts from a chat are deleted with that chat, including when the custom conversation retention period removes it.
- **A scheduled task.** Deleting the task deletes the sessions that its runs started.
- **A project in the new projects experience.** A user's deletion removes the sessions of its conversation and threads, and deleting the project through the Compliance API removes its remote sessions too.

After deletion, the remote session endpoints no longer return the session, and its transcript cannot be recovered through the Compliance API.